A prompt function in a Python Model Context Protocol (MCP) server built with FastMCP returns messages: its return type is `list[base.Message]`, and it can construct items with `base.UserMessage`. Those message types need their own import, separate from the line that brings in `FastMCP`. The module that holds them is `base`, found under `mcp.server.fastmcp.prompts`, and both lines below belong in a server that defines prompts.

```python
from mcp.server.fastmcp import FastMCP
from mcp.server.fastmcp.prompts import base
```